**Could you walk me through a concrete Claude Tag Bundle Domain? I'd like to see actual values rather than field names.**

Anthropic's sample response for List Bundle Domains, the beta Claude API organization endpoint, contains one entry. Its action type is `allow`. Its `match` object names a single host, `example.com`, and three HTTP methods: `GET`, `HEAD` and `OPTIONS`. The only path pattern is `^/docs(/|$)`, and the only port is 443. The `condition` key inside `match` is null, and the entry's `read_only` field is false. The entry carries more than a hostname: it also lists methods, a path pattern and a port.